**Q: Can you walk me through what happens to a finding inside Kai's platform, from raw data to somebody fixing it?**

Kai's AI-native security platform, which uses Claude as its analysis layer, starts by autonomously pulling data from scanners, logs, asset inventories, and threat feeds. Multiple investigative agents correlate that data to separate true exposures from noise. Next, Kai scores severity in the context of the environment, assessing network reachability, vulnerability chaining, and real-world exploitability so that the issues that matter surface first. Each validated exposure then gets a remediation plan, which is routed to the responsible owner. Ticketing and verification are built into the pipeline.